Elena, a technical writer whose manuals live in git, keeps a second terminal open just to check her branch and pending edits while Claude Code works. The git example for the status line, Claude Code's scriptable bottom bar, replaces that window.

The script tests for a repository with `git rev-parse --git-dir` and reads the branch with `git branch --show-current`. It counts the lines of `git diff --cached --numstat` for staged files, shown as green `+N`, and of `git diff --numstat` for modified files, shown as yellow `~N`. These lines are the core of the Bash version:

```bash
if git rev-parse --git-dir > /dev/null 2>&1; then
    BRANCH=$(git branch --show-current 2>/dev/null)
    STAGED=$(git diff --cached --numstat 2>/dev/null | wc -l | tr -d ' ')
    MODIFIED=$(git diff --numstat 2>/dev/null | wc -l | tr -d ' ')
fi
```

Outside a git repository, the full example prints only the model name and directory.